Every time Claude Code announces it is finished, Tomás types "did you run the tests?" on his Node project. He wants the check to happen without the reminder.

An agent hook on the `Stop` event, which fires when Claude finishes responding, can verify that tests pass before Claude is allowed to stop. It goes in a settings file:

```json
{
  "hooks": {
    "Stop": [
      {
        "hooks": [
          {
            "type": "agent",
            "prompt": "Verify that all unit tests pass. Run `npm test` and check the results. $ARGUMENTS",
            "timeout": 120
          }
        ]
      }
    ]
  }
}
```

The hook spawns a subagent that can use tools. `$ARGUMENTS` inserts the hook's JSON input into the prompt, and `timeout` is in seconds. To let the hook run the tests, Tomás also needs an allow rule such as `Bash(npm test *)`. Agent hooks are experimental; for production workflows, command hooks are preferred.